**Getting a copy of a live translation from someone else's phone**

*My host used Claude on her phone to translate while she gave me directions and restaurant tips. I'd love to reread them. How do I get that text?*

Ask her to share the conversation with you. With live translation, both people use a single phone, and the conversation is saved as text in the chats of the person whose phone it was. She will find it there under the names of the two languages, such as "English and French," and sharing is one of the things she can do with it.

Live translation is in beta on Pro, Max, and Ultra plans, in Claude for iOS (iPhone only) and Claude for Android.